A developer whose Zoom RTMS integration misbehaves can rule out the most frequent problems quickly before starting a long investigation. The partner-built Zoom plugin for Claude, published in the anthropics/knowledge-work-plugins repository on GitHub, includes a file for that first pass. It opens with the instruction "Use this before deep debugging." The file is the plugin's `skills/rtms/RUNBOOK.md`, and its title is the RTMS 5-Minute Preflight Runbook.